# Practice problems: registering a customer's EFS bucket with the Admin API

These exercises concern Enterprise Frontier Safeguards (EFS) on Claude Platform, where an organization registers a bucket that its customer holds.

**Problem 1.** A customer was onboarded this morning, and Anthropic hasn't yet approved their user profile. Can setup begin?

*Answer:* No. It requires an approved user profile, the Organization Admin role, and organization access to EFS. Registering the customer's key also requires access to customer-managed keys.

**Problem 2.** What is missing from this Python SDK call?

```python
storage = client.beta.organization.external_storage.create(
    display_name="Example Co retention",
    provider_config={
        "type": "aws",
        "account_id": "444455556666",
        "bucket_name": "exampleco-claude-retention",
        "region": "us-east-1",
    },
)
```

*Answer:* It lacks `user_profile_id`, for example `user_profile_id="uprof_011CZkZCu8hGbp5mYRQgUmz9"`. The request to `POST /v1/organizations/external_storage` must carry the customer's user profile ID. It can't be added after registration, and without it the bucket can receive other customers' data.

**Problem 3.** How is that field spelled in other SDKs?

*Answer:* It is `UserProfileID` in C# and Go, `userProfileId` in Java, and `userProfileID` in PHP.

**Problem 4.** How do you read the result, and what changes for Google Cloud Storage?

*Answer:* Read `storage.id` and `storage.status.type`. For Google Cloud Storage, send the same request with a `gcp` `provider_config`, which is `providerConfig` in Java and PHP and `ProviderConfig` in C# and Go.

**Problem 5.** Every prerequisite is met. What else comes before the attach?

*Answer:* Review what the customer can see. During the beta, talk to the Anthropic account team before attaching the bucket or registering a key, because the attach can affect whether Transcripts and Safety Cases arrive in the organization's buckets, its own included.